# How to handle "Sign in again to continue" in the Claude Desktop Code tab

The Code tab of the Claude Desktop app shows a card reading `Sign in again to continue` when a local, WSL, or SSH session needs a new saved sign-in and you haven't signed in recently. For these session types, seeing it up to about once a month for each account and organization on each computer is routine. That holds whether or not you use single sign-on (SSO).

**Step 1: Sign in.** Click **Sign in again** on the card, then sign in.

**Step 2: Check for a banner.** If a banner at the top of the Code tab begins with `Sign in again to use Claude Code`, click **Sign in again** on that banner.

**Step 3: Note how soon the prompt returns.** If these sessions ask again within three weeks, with the same account and organization on the same computer, check which version of Claude Desktop you run.

**Step 4: Update if the version is older than v5.11492.0.** The route depends on your platform:

| Platform | How to update |
| :- | :- |
| macOS | **Claude > Check for Updates…** |
| Windows | **Help > Check for Updates…**, or the Microsoft Store if the app was installed from there |
| Linux | Update through apt |
| Organization with auto-updates turned off | Ask your administrator for v5.11492.0 or later |

**Step 5: Escalate if needed.** When the early prompts continue on v5.11492.0 or later, contact support.